Ranges returned after an IP allowlist write may come back in a different order than they were sent. Submitting `198.51.100.0/24`, `203.0.113.0/24` and `2001:db8::/48` yields a list with `2001:db8::/48` in second place, because the saved list is sorted as text. Alongside it comes a fresh `ip_ranges_version`. Partial saves don't occur: all changes are stored or none are. This is how `POST /v1/organizations/ip_allowlist` behaves in the Claude Admin API (beta).